**I've always relied on CLAUDE_CODE_SUBAGENT_MODEL winning over whatever an agent definition says. After updating Claude Code, my agents use their own models. Bug?**

No, the precedence changed. Before Claude Code v2.1.251, `CLAUDE_CODE_SUBAGENT_MODEL` overrode both the model passed per invocation and the `model` field in the agent's definition. From v2.1.251 on, it is a default, and two sources beat it:

- a model that Claude passes when it spawns the agent
- a `model` field in the agent's definition, which counts even when its value is `inherit`

An agent whose definition names a model, or says `inherit`, therefore isn't governed by the variable. To change that precedence, set `CLAUDE_CODE_SUBAGENT_MODEL_FORCE` to `1`, which forces one model onto subagents, teammates, and workflow agents and requires v2.1.257 or later.